**Q: Our error dashboard is how we catch bad deploys. What could it miss when we switch our Messages API calls to Claude Sonnet 5.6?**

Quite a bit, because several changes in Claude Sonnet 5.6 alter behavior while every request still succeeds. Three examples:

- **Effort:** Coming from Claude Sonnet 5.5, Sonnet 5 or Sonnet 4.6, a request that sets no effort level runs at `medium` rather than `high`.
- **Token counts:** The API can add a different number of tokens for your system prompt and tools. From Claude Sonnet 4.6, Sonnet 4.5, Sonnet 4 or Haiku 4.5, the same text also produces about 30 percent more tokens.
- **Thinking blocks:** The API drops the ones that a target model can't read when a conversation changes models, and drops Claude Sonnet 5.6's blocks in an unrelated account.